# Design note: keeping bulk material out of Claude Code's context

**Goal.** Give Claude the information a task needs while spending fewer tokens to obtain it. Four mechanisms in Claude Code cover four sources of waste.

**Large outputs: hooks.** A custom hook can preprocess data before it reaches Claude. Having Claude read a 10,000-line log file to find errors costs tens of thousands of tokens. A hook that greps the log for `ERROR` and hands back only the matching lines brings that down to hundreds.

**Project orientation: skills.** A skill supplies domain knowledge so that Claude does not have to explore for it. A "codebase-overview" skill could describe the project's architecture, its key directories, and its naming conventions. On invoking the skill, Claude has that context immediately and avoids reading multiple files to work out the structure.

**Symbol lookup: code intelligence plugins.** In typed languages, these plugins replace text-based search with precise symbol navigation, which reduces unnecessary file reads in unfamiliar code. A single "go to definition" call stands in for a grep and the reading of several candidate files. After edits, installed language servers report type errors on their own, so Claude sees mistakes with no compiler run.

**External services: CLI tools.** Where a command-line tool such as `gh`, `aws`, `gcloud`, or `sentry-cli` is available, prefer it to an MCP server. Claude can run CLI commands directly, and they add no per-tool listing to the context.

| Source of tokens | Mechanism |
| - | - |
| Long logs | Hook |
| Learning the project layout | Skill |
| Finding definitions in typed code | Code intelligence plugin |
| Tool listings from MCP servers | CLI tool |